Before a team learning session, a backend engineer ran the setup check for Anthropic's building-blocks code-along on an older laptop. The check complained that the installed Python library for talking to Claude was out of date.

Building-blocks is a set of six short Python programs in the cwc-workshops repository, materials from Anthropic-run Code with Claude workshops. Each program uses the plain Messages API and needs nothing beyond the SDK. The script `check.py` verifies the setup, and when it says the SDK is too old, the documented fix is to upgrade the `anthropic` package:

```bash
pip install -U anthropic
python check.py
```

The engineer runs the upgrade inside the activated `.venv` from the setup steps. A healthy result is three lines from `check.py` that start with `ok`. The code-along also requires Python 3.10 or newer.